job-post-builder and hiring-screener are the hiring skills in the Claude Small Business plugin (Pro, Max, Ultra, Team or Enterprise plan). job-post-builder writes a job post, a structured interview guide with a scoring rubric, and an offer letter template. It needs no connector, though Docusign, Gmail and Google Drive are optional. hiring-screener ranks applicants against the job's requirements, drafts replies, and schedules interviews, using Docusign, Gmail, Google Calendar, Google Drive, Gusto, Microsoft 365 and Trello by default.